Still signing in through the mock provider from the quickstart? That choice determines which file you edit to give a self-hosted Claude Managed Agents server its SMTP details. Email setup starts by adding a `mail` block and a console address to the settings file, and ends with a server restart. For a deployment that uses the quickstart's mock sign-in provider, the settings file to open is `compose.config.oidc.yaml`.